**Three tool features, only one of them beta (Go)**

Sorting Claude API tool features by what they require in the Anthropic Go SDK gives a simple split. Sample inputs for a custom tool need no header and no beta namespace. Neither does naming code execution as a tool's allowed caller, the setup known as programmatic tool calling. These are the `InputExamples` and `AllowedCallers` fields of `anthropic.ToolParam`. Using tools from a remote MCP server is the exception: that request carries `anthropic.AnthropicBetaMCPClient2025_11_20` in `Betas` and goes through `client.Beta.Messages.New`, because the MCP connector is beta.